When a salesperson's laptop goes missing, Wen, the Microsoft 365 administrator, revokes that user's sessions. She wants Claude Desktop's access to Microsoft 365 to end within minutes as well.

In third-party (3P) deployments, `continuousAccessEvaluation` covers this. Claude Desktop v1.49585.0 (2026-09-08) added it to the Microsoft 365 entry in `managedMcpServers`, and it defaults to `enabled`. The bundled connector's sign-ins, through the OS sign-in broker as well as the browser, then request Continuous Access Evaluation tokens from Microsoft. These tokens can live up to about 28 hours, but they are revoked within minutes when an administrator revokes sessions or a tenant network policy no longer allows them. Wen keeps the default. An administrator who prefers standard one-hour tokens on every sign-in path sets the value to `disabled`.